`group_member_removal_failed` is a Claude Compliance API activity type, returned by `GET /v1/compliance/activities`, that records a failed request to remove members from a group. Some of the requested members may have been removed before the failure. The object has a required `group_id` and an optional `member_ids` array with the tagged IDs of the members that the request attempted to remove. Those IDs are always recorded as user IDs, since whether a member was a service account is only established once its removal succeeds.